Upgrading ahead of a leaf format change does not disturb verification of your Access Transparency log (beta), because newer verifier releases still rebuild older leaf versions. The scheduled job keeps its organization, state file and timing, and only the binary is replaced:

```bash
go install github.com/anthropics/axt-verify/cmd/axt-verify@latest
axt-verify --org 25f6429a-3293-49bf-afed-cb312911554b \
  --state /var/lib/axt-verify/25f6429a-3293-49bf-afed-cb312911554b.state \
  run
```

The `go install` line fetches the newest release. To learn whether you need it, look at the release that `axt-verify version` reports.